**`provenance: null` versus `client_asserted`**

`provenance: null` is the mark of verified content, captured by the Claude API, in a Compliance API local session transcript (Claude Enterprise). Within that verified set, assistant turns alone have a non-null `model`, naming the model that served the turn; user messages have `model` set to `null`. By contrast, `provenance.type` `client_asserted` labels an assistant message that the client sent as conversation history and that matched no captured response. Who wrote it is unverified, and its `model` is `null`.